When an attribute of Anthropic's Terraform provider becomes sensitive, the compatibility check does not say so and reports a planned update in its place. A failure linked to no file or resource has no location and is given as a single finding for the entire workspace. Some changes go undetected: type changes on computed data source attributes or on resource attributes the baseline (OLD) holds only as null, destroys that OLD refuses, and the new provider's plan for a configuration OLD validates yet won't plan, like an imported resource's. The check with these limits is `tfcompat` in anthropics/terraform-provider-anthropic.